# Backlog tickets for a Sign in with Claude rollout

A team with a web app and a command-line tool wrote these tickets for Sign in with Claude.

**Ticket 1: Record the beta status before choosing a launch audience.**
Sign in with Claude is a Beta Service. It is prerelease software that might not be suitable for production use, and its endpoints, parameters, and behavior can change while the beta lasts. It falls under our agreement with Anthropic, such as the Commercial Terms of Service, and under the Service Specific Terms. Done when the launch plan states this.

**Ticket 2: "Connect Claude" in account settings.**
Users on this screen are already logged in to our product and are adding Claude as a login method. In that case the flow has to start from a form. Done when the control submits a form instead of being a link.

**Ticket 3: Sign-in for the CLI.**
The CLI waits for the sign-in's result, as desktop and mobile apps do. Such an app must complete the sign-in on the device that runs it, or someone else can end up signed in as our user. Done when completion happens on the machine running the CLI.

**Ticket 4: New ID tokens after the first sign-in.**
We will need a new ID token later. The request for a refresh token belongs in Step 1, when the user is sent to the authorization endpoint. Done when that step asks for one.

**Ticket 5: Help-center text for the approval page.**
With the scopes `openid email`, users see **Confirm your identity** and **Share your email address**. The page doesn't ask for an organization for those scopes or for `profile`. Done when the article matches.